Intent, under the `auto` permission policy in Claude Managed Agents (beta), means what you have asked for. Tool results, fetched webpages, MCP server responses, and messages between session threads are not counted as intent. The server can nevertheless read them as part of the session, and their content can influence a later decision. When a `user.message` event sets a condition for a call, a tool result can serve as evidence that the condition holds, so a false result can lead the server to allow that call.